One run of a log checker at a pottery-class booking site fails with `400`. The stored state shows why: the signed statement it is comparing against describes a log with zero entries, and the code dutifully asked for proof of growth starting from zero.

In the Access Transparency transparency log (beta), that statement is a checkpoint and its entry count is the tree size. The Compliance API endpoint `GET /v1/compliance/transparency_log/consistency?from={size}` rejects any `from` below 1 with `400`. No proof is needed in this case anyway, since every log extends the empty log. The verifier adopts the latest checkpoint directly.

```python
if held_tree_size == 0:
    held_checkpoint = latest_checkpoint
else:
    params = {"from": held_tree_size}
```

The first branch skips the request entirely. The second builds the query for the consistency call, where the held size must not exceed the latest checkpoint's tree size.